Scrolling through editor autocomplete, a developer on a winery tasting-notes product expects key registration and storage settings to share one namespace in Anthropic's Python SDK. They don't.

For a platform setting up Enterprise Frontier Safeguards (EFS, in beta; Preview on Google Cloud), a key is registered with `client.organization.external_keys.create`. Storage settings are saved and read with the beta methods `client.beta.organization.providers.google.projects.data_controls.update` and `.retrieve`. The link between them is the ID starting with `ekey_` that registration returns, passed per region in `cmek`, the customer-managed encryption key settings. All of these calls need an admin sign-in.

```python
client = anthropic.Anthropic()
data_controls = client.beta.organization.providers.google.projects.data_controls

data_controls.update(
    "123456789012",
    cmek={
        "type": "enabled",
        "external_key_ids": {"us": "ekey_011CZkZFr7KpXc4nMgSvQh3w"},
    },
    storage={
        "type": "enabled",
        "buckets": {
            "us": {
                "project_number": "BUCKET_PROJECT_NUMBER",
                "bucket_name": "YOUR_BUCKET_US",
            },
        },
    },
)

print(data_controls.retrieve("123456789012"))
```